An IT lead at a design agency, Fatima, has been asked what Anthropic's agent for office work can actually do that a chat window cannot. She needs a short, accurate list for a meeting with the partners.

The Claude Cowork product guide, which Anthropic published on June 5, 2026, addresses that question. It explains what makes Claude Cowork different from conversational AI tools and describes its core capabilities, which include local file access, subagents, long-running work and scheduled tasks. Anthropic introduces these four with the word "including," so Fatima should present them as named examples and not as a complete inventory. On the first item, Anthropic states that Claude Cowork runs in the Claude desktop app and reads and writes local files. For detail on the capabilities, the guide is the document she can pass to the partners.